**Working on code that lives on another machine**

A developer whose project sits on a build box, a cloud workstation or a development server can work on it from Claude Desktop without bringing a copy to their own device. Claude Desktop connects to that machine over SSH and displays the session locally, while the file edits, the commands and the model requests to the inference endpoint all come from a Claude Code engine running on the remote machine. This kind of Code session is called an SSH remote session. Users of Claude Desktop on third-party (3P) need 1.40609.0 or later for it.